**Does the Scriptivox plugin for Claude only handle English audio?**

No. According to its listing in the Claude marketplace, Scriptivox turns recorded audio and video into text in 119 languages. It accepts video as well as plain audio. The output carries speaker labels, which mark who is talking, and timestamps, which tie each part of the text to a moment in the recording. The listing describes the resulting text as accurate; that description and the count of 119 languages are the listing's own claims. The plugin also includes a tool named `get_supported_languages`.